**Three tool calls expected, only the first came back**

*So here's a puzzle. My `claude-opus-5-6` agent normally issues three strict tool calls in a turn. This time I got one, and the stop reason wasn't the usual one. Did the API drop the others?*

It may have. With strict tool use (`strict: true` on tools) in the Claude API, an early stop changes what the response contains. A strict call that doesn't match its schema is left out, and the calls after it are left out too. If the second call didn't match when the response stopped, both the second and the third would be gone. On a stream, the block for the non-matching call can stay open.

Don't run the surviving call either. Tools should run only when `stop_reason` is `tool_use`.